**`max_jwt_lifetime_seconds` on a federation issuer**

`max_jwt_lifetime_seconds` sets the maximum allowed spread between the `iat` (issued-at) and `exp` (expiry) claims of assertions from a federation issuer, an external OIDC identity provider registered in the Claude API. Valid values run from 1 to 176400 seconds, which is up to 49 hours. Assertions must carry both claims, and one with a missing `iat` is rejected. The number is an optional body parameter of Update Federation Issuer; this body sets a one-hour limit:

```json
{"max_jwt_lifetime_seconds": 3600}
```